The `computer_toolset_20260801` toolset is how computer use gets declared in Messages API requests to Claude Fable 5.2 (`claude-fable-5-2`). It replaces the older tool type `computer_20251124`. Claude Fable 5 accepts that older type when its beta header is sent, but Claude Fable 5.2 answers a `tools` entry of type `computer_20251124` with a 400 error on every platform apart from Amazon Bedrock. A migration from Claude Fable 5 should swap the older entry in `tools` for the toolset.